**Checking the response after creating a `wag` credential**

A `wag` credential is the vault entry behind workload authorization grants (beta) in self-hosted Claude Managed Agents. Once you create one, read the response and compare it with your request. If you sent a scope or a tenant and the response either lacks it or shows `null`, delete the credential. Then add it again with the documented request, using the `--auth` flag if you work with the `ant` CLI.